# Code review: "Add corporate launcher for Claude Code"

The change tries to make Claude Code (v2.1.208 or later, not on Windows) start its own processes through the company's launcher script, using `CLAUDE_CODE_PROCESS_WRAPPER`.

**Submitted: `.claude/settings.json` in the repository**

```json
{
  "env": {
    "CLAUDE_CODE_PROCESS_WRAPPER": "/opt/corp/launcher"
  }
}
```

*Blocking.* The JSON is right, but the file is wrong. Claude Code disregards this variable in `.claude/settings.json` and `.claude/settings.local.json`, leaving just a warning in the debug log, and it never reads the `processWrapper` key from those files either. The rule exists so that a committed file can't put a binary ahead of every Claude Code process on someone's machine. Move the block to `~/.claude/settings.json` for a single machine or to managed settings for everyone. Managed settings suit a mandatory launcher: their value overrides the user's `~/.claude/settings.json` and any shell export, so nobody can redirect self-spawned processes to another launcher.

**Submitted: a line for everyone's shell profile**

```bash
export CLAUDE_CODE_PROCESS_WRAPPER=/opt/corp/launcher
```

*Blocking.* An export doesn't replace the settings entry. The background service runs detached, starts on demand, lives longer than the shell and doesn't re-read profiles. An `env` block is what it inherits from.

**Submitted: `/opt/corp/launcher`**

```bash
#!/bin/sh
# sandbox and network setup
"$@" &
```

*Blocking.* The absolute path is fine, and the script does receive the complete Claude Code command as its arguments. The last line has to replace the script with that command, though. Forking a child and exiting leaves an orphan that the background service can't track. Change it to:

```bash
#!/bin/sh
# sandbox and network setup
exec "$@"
```

*Minor.* The install step needs `chmod +x` so that the launcher is executable.